A working group lead in the Model Context Protocol (MCP) project notices that planning for the next release has begun while the current one is still unpublished, and he is unsure who is responsible for which. MCP release cycles overlap by two months, and the release manager roles are arranged around that overlap.

For the next release, the person in charge is the current secondary release manager. During the overlap that person also serves as primary release manager for the following cycle and leads its planning together with the newly chosen secondary. For the current release, the outgoing primary release manager remains accountable until it is published. If the lead is worried about an unresolved item getting lost between cycles, the handoff notes address that: on release day the release managers complete them with the outstanding issues and the owner of each.